**Q: I thought anything sent to `/v1/messages` could be charged to a linked customer. Are there exceptions I should handle in code?**

Yes, code execution is one. Linked billing, the beta Claude Platform OAuth feature that lets a customer's Claude organization pay for usage in your product, works on the Messages API, but a request that bills a customer can't use billable code execution features. When one request does both, the Claude API refuses it with a 400.

Send those requests as ones that your own organization pays for. The exception to that advice is an organization that Anthropic has limited to billing customers, which must bill every model request to a linked user profile and so can't pay for a request itself.